**One setting in our bootstrap response never takes effect in Claude Desktop on third-party (3P), while the others work fine. What should I check?**

Look the key up in the configuration reference and see whether it carries the label **MDM only**. Claude Desktop on 3P ignores keys with that label when they arrive in a bootstrap response, meaning the configuration that the app fetches from your bootstrap server.

The fix is to set the key on the device instead, either in the MDM profile or in the local configuration file. Sending it from the server again won't help, because the app disregards it there.